Stripping a reminder out of an earlier turn and then replaying the conversation to Claude Mythos 5.1 leaves the later `thinking` blocks out of step with what produced them. If the Claude API enforces its comparison on that request and no alternative was requested, the response is a 400 error. The comparison is the preserved-thinking check, and rejection is its default reaction to a mismatch. Discarding the stale blocks through `drop_block` happens only for callers who opt in.